**I thought TLS made a man-in-the-middle impossible on an MCP tunnel. Wrong?**

Claude Enterprise. My mental model is that a verified certificate rules out a fake proxy.

**Answer:** Partly wrong. The tunnel's TLS session does nothing against an attacker who holds enough credentials to impersonate your proxy. Any single one of these sets lets them run a proxy Anthropic trusts:

- a connect token plus a setup token, which lets them add their own certificate authority (CA)
- a connect token plus a private key, either your CA's or your server certificate's
- the account of an Owner, who can create both tokens

Once the fake proxy is trusted, the attacker can read your requests, and that includes the OAuth tokens carried in them.